**Q: Upgraded Claude Code, and `sonnet` now errors. We turn thinking off through an environment variable. Related?**

Probably. Claude Code 2.1.354 made a breaking change to `sonnet`: Claude Sonnet 5.6, which that release made the default Sonnet on most plans and providers, gives an error if `CLAUDE_CODE_EXTRA_BODY` sets thinking to `disabled` or `between_tools`.

There are two fixes. You can drop the thinking setting from `CLAUDE_CODE_EXTRA_BODY` and stay on Sonnet 5.6. Or you can pin Claude Sonnet 5.5, which accepts `between_tools`. Check which of the two values your variable holds before you choose, since `between_tools` is the one that pinning Sonnet 5.5 is stated to cover.